Before approving a deploy, a reviewer at a real-estate listings company wants to see the exact lines edited in the prompt of their Claude-based listing writer. The test report gives a score and a short explanation, but no line-by-line comparison.

The claude-api skill's eval report draws that view from `change.patch`. Each non-baseline variant directory, such as `v1` or `v2` (one per tested version after `baseline`), should contain it. The file is a unified diff of the harness files that were edited, such as the prompt in this case. It is cut against the project's real source paths rather than scratch copies.

If `change.patch` is absent, the report's Harness Changes panel has no diff view. The builder raises no error about it, so the developer should add the patch whenever a new variant directory is created.